**Where the compaction beta goes on bedrock-runtime**

The request body is where `compact-2026-09-04` belongs when an application calls Claude on Amazon Bedrock (bedrock-runtime). That value is the beta required for background compaction, which summarizes earlier messages while new turns continue and then replaces the summarized messages with the returned block. A developer using a supported model such as Claude Fable 5.2 on bedrock-runtime reaches this beta feature through the InvokeModel API.